A request to Claude Opus 5.6 that ends `messages` with an `assistant` message gets a 400 error from the Claude API. The same happens on all models other than Claude 4.5 and earlier ones, and those requests need another approach. Within the older group, the technique works only while the model isn't retired on the developer's platform, since a retired model fails every request. This technique is called a prefill.